# Design Note: Thinking Defaults When One Service Calls Several Claude Models

A service that routes Claude API requests across models cannot assume that leaving out the `thinking` parameter means the same thing everywhere. This note sets the rules for our request builder. Adaptive thinking means `{"type": "adaptive"}`, extended thinking with no fixed token budget. Effort means the `output_config.effort` setting.

| Model | `thinking` omitted | `{"type": "disabled"}` |
|---|---|---|
| Opus 4.8, Opus 4.7 | No thinking | Not needed, since omission gives no thinking |
| Claude Opus 5 | Adaptive thinking runs | Accepted at effort `high` or lower; 400 with `xhigh` or `max` |
| Claude Opus 5.5, Claude Opus 5.6, Claude Sonnet 5.6 | Thinking is always on | 400 at every effort |

**Moving from Opus 4.8 or 4.7 to Claude Opus 5.** A route that omitted `thinking` to avoid reasoning will begin running adaptive thinking. To keep it off on Claude Opus 5, the builder sends `{"type": "disabled"}` and caps effort at `high`.

**Routes on Claude Opus 5.5, Claude Opus 5.6 or Claude Sonnet 5.6.** The builder never sends the disabled setting or a thinking budget, because each returns a 400. It omits `thinking` or sends the equivalent adaptive value, and adjusts depth through effort.

**Explicit effort.** Those three models default to `medium`, while Claude Opus 5 defaults to `high`. The builder states effort on these routes so that a model swap does not change the level unnoticed.

**Claude Haiku 5.5.** Thinking is adaptive only and on by default, and `budget_tokens` returns a 400, so the builder strips that field.